Opening each uploaded slide deck to guess whether it is internal was a sportswear brand developer's first design. Then he noticed that the decks already carry Microsoft Purview sensitivity labels (MIP labels), and wondered whether the label alone could decide an upload to claude.ai.

It can, with the file checks of Inference hooks, which are in beta for Claude Enterprise organizations. With **Check files** on, a `file` event fires for a covered file before it is stored. The organization's AI security server receives a file frame holding the file's metadata and sensitivity labels, and it answers allow or deny. **Send file content**, the Owner setting that adds the whole file to the frame, can stay off. A refused upload isn't stored.

His design needs one caveat: file checks cover only some uploads on claude.ai, and they don't cover every way that content reaches Claude.